Claude Approvals is a Claude Ship check that tests GitHub pull requests against an approval policy and reports who still has to approve. You write the policy file yourself. It can set how many people have to approve changes to a given path, and where Claude can post an approving review. Claude Approvals is in public beta on Team and Enterprise plans, and it blocks a merge only where it is a required check in GitHub, normally not in observe mode, in which it reports what the policy would decide.